**A health widget goes blank after an upgrade**

Andrei's status page shows when Claude monitoring data was last delivered and what the latest failure was. After he updated his PHP dependencies, those cells turned empty, and his deletion log stopped recording which item was removed.

The fields of beta telemetry destinations moved in version 1.22.0 of the Anthropic PHP SDK (2026-12-16), which removed the deprecated ones. Andrei changes three paths:

| Before | Since 1.22.0 |
|---|---|
| `delivery_health.last_error` | `delivery_health.traces.last_error` |
| `delivery_health.last_error_at` | `delivery_health.traces.last_error_at` |
| `delivery_health.last_success_at` | `delivery_health.traces.last_success_at` |

For the log, the API's response to a delete has `telemetry_destination_id` instead of `id`, so he records that field. These names match the generally available telemetry destinations API, because the beta resource took on the same fields in that release.